**Which Claude Messages API type carries the code `"available_tools_limit_exceeded"`**

A developer who meets the string `"available_tools_limit_exceeded"` while using the Claude Messages API is looking at the value of an `error_code` field.

```json
{ "error_code": "available_tools_limit_exceeded" }
```

That literal is the only value defined for the field on its object, so code can match it exactly. The error details object that Anthropic defines with this code is named `AvailableToolsLimitExceededErrorDetails`.